An API diagram for a pharmacy-supply distributor's ordering assistant has one empty box. The technical writer knows the team lists its Claude agents with a terminal command but cannot say which HTTP method, path, and host sit underneath, and has penciled in a guess.

The `ant` CLI answers this when the command runs with `--debug`, which prints the exact HTTP request and response to stderr:

```bash
ant --debug beta:agents list
```

The trace begins:

```text
GET /v1/agents HTTP/1.1
Host: api.anthropic.com
```

So `ant beta:agents list` is a `GET` request to `/v1/agents` on `api.anthropic.com`. The path has no beta segment. Agents are a beta resource, and the CLI signals that through a header, `Anthropic-Beta: managed-agents-2026-04-01`, which it sends automatically for this command. The box in the diagram can carry the method, path, and host exactly as printed.